**I assumed that any organization with a Claude API key could read its RBAC groups through the API. Is that right, or is there a plan restriction I missed?**

There is a restriction. The RBAC Groups API in the Claude API is available to Claude Enterprise organizations only, so holding an API key is not enough on its own. The limit applies to the RBAC Groups API as a whole, and that includes the Get RBAC Group endpoint, `GET /v1/organizations/rbac_groups/{rbac_group_id}`, which fetches one group by its ID. If your organization is a Claude Enterprise organization, the API is offered to you; if it is any other kind, the RBAC Groups API is not available.